A production supervisor argues that since the shop-floor export has far more rows, its way of writing part numbers should become the standard. The join-keys reference in the Claude for Manufacturing plugin's `data-consolidate` skill rules otherwise: "Source of truth decides direction." Each join key has a designated reference system, its source of truth. When two sides disagree on a key's shape, Claude is told to normalize toward that system rather than toward whichever side has more rows. For part numbers the reference is the ERP item master, and it stays the reference even when the MES (manufacturing execution system) export has ten times the volume. If the ERP writes `PN-4471-B` and the MES export writes `4471B`, the matching runs toward the ERP's form.